Blank columns greet a developer at a hotel housekeeping app who asked her BI tool for `num_sessions` and `lines_added` from a Claude Code usage export. The paths are wrong: the Claude Code Analytics API (Admin API) nests productivity figures inside each record's `core_metrics` object.

```json
"core_metrics": {
  "num_sessions": 5,
  "lines_of_code": {"added": 1543, "removed": 892},
  "commits_by_claude_code": 12,
  "pull_requests_by_claude_code": 2
}
```

Her columns should point at `core_metrics.num_sessions`, `core_metrics.lines_of_code.added` and so on. `num_sessions` is the number of distinct Claude Code sessions initiated by the actor, which is the user or API key named in the record. `added` and `removed` are totals of lines that Claude Code changed across all files. Since one actor can have several records per day, per-person figures need those records added together.